Restating a close methodology, renewal scoring criteria or standard contract positions in every Claude session is repeated overhead, and results may differ by who writes the prompt. Detailed instructions do work for many of these workflows, but sources, criteria and output format must be spelled out again each time. Storing them as skills in a Claude plugin removes that repetition. A team might build its own `/due-diligence`, `/renewal-score` or `/monthly-close` skill, which any teammate can then run and get consistent quality.